A developer has taken over a neighborhood bakery's sprawling website and wants a list of every address on it before redesigning anything. He also wants to read what other sites on the web say about sourdough delivery, without opening each result by hand.

Two commands in the Firecrawl plugin for Claude Code handle these tasks. To inventory the bakery's site, he runs `/firecrawl:map`, which discovers all URLs on a site. To research the wider web, he runs `/firecrawl:search`, which searches the web and gives back scraped results, meaning content extracted from the pages it finds. The two differ in direction: map looks inward at one known site and lists its URLs, while search starts from a query and looks across the web.